**Q: The model I'm using can't do the API's automatic summarizing. Can I build that myself for a long computer use run?**

Yes. Anthropic's May 13, 2026 article on computer and browser use with Claude describes client-side compaction for models that don't support server-side compaction, or for developers who want full control. After each API call, read the total input token count from the response's usage field. When it crosses a threshold, for example 90% of the context window, send the conversation to a summarizer model and use your compaction prompt (the instructions for what the summary must preserve) as the system prompt. Then replace the message history with the summary plus a few recent screenshots, and continue the agent loop.